**Our chat history table only stores strings**

*We save each assistant reply as plain text. Will that break a multi-turn conversation that uses Agent Skills, given the response also had code execution blocks?*

Text is enough for a normal follow-up turn, provided you also keep the container ID. In a multi-turn Agent Skills conversation on the Claude Messages API, `container.id` carries the execution state, so the assistant turn can be rebuilt from text blocks alone. In the Python SDK:

```python
assistant_turn = {
    "role": "assistant",
    "content": "\n".join(
        block.text for block in response1.content if block.type == "text"
    ),
}
```

Send `response1.container.id` as `id` in the next request's `container` object, beside the Skills. A response that stopped with `pause_turn` is handled differently: that one goes back as-is.